**One service of ours calls both `claude-haiku-4-5-20251001` and `claude-sonnet-5`. Can they share a single function for picking up a dropped stream?**

Most of it can be shared, but one step has to branch on the model generation. With either model, you save the content that arrived from the Messages API before the failure, send a follow-up request, and stream the rest. The follow-up request is where they differ. For Claude 4.5 models and earlier, such as `claude-haiku-4-5-20251001`, the saved text goes in as the beginning of a new assistant message. For Claude 4.6 and later, such as `claude-sonnet-5`, it goes inside a user message that instructs the model to continue from where it left off. Streams with structured outputs or strict tools skip this technique: discard the partial output and resend the request.